**Handling array and primitive tool results in an MCP client**

A Model Context Protocol (MCP) client that wants to use a tool returning a bare list of users or a single number has to drop the assumption that the structured result is a JSON object. It takes whatever JSON value arrives in `structuredContent`, then checks the value against `outputSchema` whenever the tool provides that schema. These two behaviors make up the client upgrade in the migration path of SEP-2106, created 2026-01-06 and Final, the proposal that opened tool schemas to JSON Schema 2020-12.